The Activity object of the Claude Compliance API Activity Feed has a unique string `id`, an RFC 3339 `created_at` for when the activity occurred, and a string `type`. Its `actor` is a discriminated union whose own `type` decides the remaining actor fields. Type-specific fields such as `claude_chat_id` or `claude_file_id` are added per activity type. `organization_id` and `organization_uuid` (same scope, as a UUID) are string or null: `null` for events not tied to an organization, such as activities that belong to an account, and the receiving organization on a copy of an activity.